Writing a thin HTTP client by hand, Svetlana has the URL and body ready for editing a container of agent memories on Amazon Bedrock. She is unsure which Anthropic-specific headers the call understands.

The beta Update a Memory Store endpoint of Claude Managed Agents on Amazon Bedrock, `POST /anthropic/v1/memory_stores/{memory_store_id}`, accepts two such headers, and both are optional. `anthropic-version` is a string. `anthropic-beta` is an array of AnthropicBeta values. An example request to this endpoint sends them with these values, next to the JSON content type:

```
Content-Type: application/json
anthropic-version: 2026-10-21
anthropic-beta: managed-agents-2026-04-01
```

Svetlana adds the three lines to her client. That same example request is signed with AWS SigV4 credentials, which her client handles separately from these headers.